Sixty hand-written `if` branches sort incoming events in a veterinary clinic's intake assistant, and the developer wants a handful of handlers instead.

The naming convention in Claude Managed Agents (beta) makes that possible. Persisted event type strings take the form `{domain}.{action}`, so splitting at the dot yields a domain such as `user`, `agent`, `session` or `workflow_run`. For example, `user.message` goes to the user handler, `agent.tool_use` to the agent handler and `session.error` to the session handler.

The router needs to allow for two details. Event deltas, which exist only on the stream, are the exception to the pattern and need their own handling. The `workflow_run.*` events, such as `workflow_run.created`, arrive on the session's stream when the session's agent has dynamic workflows turned on, so that handler matters once the clinic enables them.